If your client exposes only error messages and hides HTTP headers, you can still learn where a Claude conversation's history changed. A rejected thinking block's error often ends by pointing at the first changed path, for example: "Content that preceded this block when it was created is missing from this request, starting at `messages.2`." Do not match on that exact string, because different edits produce different sentences and some errors have none. This diagnosis is part of the Messages API's 400 in preserved-thinking `error` mode, selected with `prefix_mismatch_behavior: "error"` under the beta header `thinking-binding-controls-2026-08-01`.